**I found an old Claude API key in one of our deployment scripts, and we have a couple of Anthropic organizations. How can I tell which one this key goes with?**

Ask the API using the key itself. Send a GET request to `https://api.anthropic.com/v1/organizations/me`, the Claude API's Get Current Organization endpoint (listed under beta), and authenticate with the key you're curious about. What comes back describes the organization associated with that key.

Put the key in the `ANTHROPIC_API_KEY` environment variable and run:

```bash
curl https://api.anthropic.com/v1/organizations/me \
    -H 'anthropic-version: 2026-10-21' \
    -H "Authorization: Bearer $ANTHROPIC_API_KEY"
```

The documented sample 200 response includes the organization's `id` and `name`, which are the values to match against your organizations.